**Will my Claude Managed Agents agent be able to read PyPI project pages with `web_fetch`, given that `allow_package_managers` is on?**

Not through that flag. Under `limited` networking, `allow_package_managers` and `allow_mcp_servers` add no hosts for `web_fetch` or `web_search`. Those two tools follow only `allowed_hosts`. Take this configuration:

```json
{
  "networking": {
    "type": "limited",
    "allow_package_managers": true,
    "allow_mcp_servers": true
  }
}
```

Package registries and the agent's configured MCP endpoints are permitted, but `allowed_hosts` lists no hosts, so no `web_fetch` call returns a page and no `web_search` call returns a search result. To let the tools read a site, add its host to `allowed_hosts`; doing so also opens that host to the sandbox.